**My web framework hands me an already-parsed object for each POST. Good enough for computing the Inference hooks HMAC?**

It isn't. Find the framework's way to read the unparsed body. For Inference hooks (Claude Enterprise organizations only), the signature covers the body bytes exactly as your AI security server received them, before any JSON parsing or re-encoding. The signed payload joins the `webhook-id` header value, a dot, the `webhook-timestamp` header value, another dot, and those raw bytes. HMAC-SHA256 is computed over the result. In Python, with `body` as the raw bytes and `key` as the decoded signing secret:

```python
import hashlib
import hmac

payload = f"{message_id}.{timestamp}.".encode() + body
digest = hmac.new(key, payload, hashlib.sha256).digest()
```

Here `message_id` and `timestamp` hold the two header values as strings.